**`.gcp-credentials.json`**

`.gcp-credentials.json` is a file that older versions of Claude Desktop on 3P created for in-app Google sign-in to Google Cloud's Agent Platform (formerly Vertex AI). Before Claude Desktop 5.1231.0, the app wrote the user's Google refresh token to this file in each session's folder. From version 5.1231.0 on, the app deletes those files at launch. The refresh token now stays in the app, which gives each session a short-lived access token.